A developer who gives Claude tools can want one of three things. If a tool call should be optional and left to Claude's judgment, the `tool_choice` type is `auto`. If some tool must be called but Claude may pick which, the type is `any`. If one specific tool must be used every time, the type is `tool`. These three were covered in the Claude Cookbook "Tool choice" notebook (May 15, 2024). Model support differs: Claude Haiku 5.5 takes the forced types, but sending `any` or `tool` to Claude Opus 5.5, Claude Sonnet 5.5 or Claude Fable 5.1 returns a 400.